`permission_policy` became available on the custom tools of `anthropic_beta_agent` and `anthropic_beta_bedrock_agent` in version 0.2.0 of the Anthropic Terraform provider, released on 2026-12-15. A custom tool takes the attribute in the same way that toolsets do, and it accepts one of three values: `{ always_allow = {} }`, `{ always_ask = {} }` or `{ auto = {} }`. For example:

```hcl
permission_policy = { always_ask = {} }
```